**Claude Enterprise IP allowlist (beta): work that continues after a block**

| Work | How long it continues |
|---|---|
| Task Claude is working on in a chat | Up to 24 hours |
| Cloud scheduled tasks in Cowork, the unified Claude experience, or Claude Code | New runs keep starting, with no time limit |

While outside the listed IP ranges, the blocked user can't open or control that chat, and can't open or change those scheduled tasks in the Claude apps.